Tech rehearsals do not stop, and neither do the cue changes that a stage manager types into her theatre assistant on the Claude API. The developer has been holding those messages in a queue whenever old history is being summarized.

With on-demand compaction (beta `compact-2026-09-04`), the queue is unnecessary. The app sends a separate request carrying `"compaction": {"type": "summarize"}` and the messages of an earlier request. While that request runs, the assistant keeps taking turns against the full, uncompacted history.

One restriction applies during the wait: nothing already sent may be edited. New cue changes are appended, and earlier ones stay as they were. On the first request after the signed `compaction` block arrives, the app drops exactly the messages it sent for summarizing and puts the block first. Everything appended since then stays, thinking included.